**Adding an external key config for an organization**

An organization that wants a new external key config in Anthropic's beta Organization API sends a `POST` request to `/v1/organizations/external_keys`. Ownership of the resulting config goes to the caller's organization. Anthropic's API reference names this operation Create External Key, and it sits alongside endpoints for listing, retrieving, updating, deleting and validating those configs.